**I'm mapping our hiring steps onto Anthropic's HR plugin. My understanding is that salary negotiation sits in the Offer stage and that a yes from the candidate hands things over to onboarding. Have I got that right?**

That matches the `recruiting-pipeline` skill in the human-resources plugin of Anthropic's anthropics/knowledge-work-plugins repository. Offer is the stage of extending the offer, and its key actions are the comp package (the compensation package) and negotiation. Accepted follows it and means that the offer has been accepted. The key action there is the transition to onboarding. Offer and Accepted are the fifth and sixth of the skill's six pipeline stages, so Accepted is where the recruiting pipeline ends.